`retry-after` is a floor, counted in seconds. It applies when Delete project, a Compliance API endpoint for Claude Enterprise organizations, returns 429 for a project in claude.ai's new projects experience and the response lacks `x-should-retry: false`. The client waits that many seconds or more, then sends the same call again. If the 429 keeps coming back, the client backs off by lengthening its waits. If `x-should-retry: false` is present, the call is not repeated at all.